# Annotated test session: first requests to a workspace with a new EFS bucket

This log follows an engineer on Claude Platform who has just pointed a workspace at a Cloud Storage bucket. Enterprise Frontier Safeguards (EFS), a beta feature, keeps the workspace's Sealed Safety Data in that customer-owned bucket once the change takes effect.

**09:00.** She sends a Messages API request that contains no sensitive data, using a credential for that workspace. It fails with a 503 error and the code `storage_not_ready`. The remedy for that code is to try again in a minute.

**09:01.** The retry succeeds. She lists the `slab/` folder, filling in the `bucket_name` and `organization_id` from her apply command:

```bash
gcloud storage ls gs://acme-claude-retention/8a3f2c1e-5b7d-4e9a-a1c6-2f4e8d0b7c35/safeguards-data/slab/
```

The command stops with "One or more URLs matched no objects." The Claude Console already shows the bucket as **Active**, but she ignores that label, because it can show before objects arrive. If the listing were to keep stopping with this message, her next step would be to contact her Anthropic account team.

**09:12.** After more test requests, the listing returns new objects. She notes what they prove: Sealed Safety Data is arriving. They say nothing about Transcripts or Safety Cases.

**09:12 to 09:22.** Only test requests go out. Anthropic's servers don't all pick up the change at once, so the workspace's Sealed Safety Data might still go to Anthropic-managed storage until 10 more minutes have passed.

Her reading of the new objects is valid because no other workspace sends data to this bucket. Had another workspace been doing so, new objects would not have shown that her change took effect, and she would have asked the account team before sending real traffic.